A ticket board at a ferry-timetable chatbot team was filled by copying rows from a Claude API savings table, top to bottom, so ticket one became "change the model". The developer who built the table had meant it as a size comparison only.

In a Claude API cost-optimization report, the ranked shortlist is sorted by savings ceiling, the upper limit of what each lever might save. That ranking is not the sequence for making changes. To prevent this misreading, the table carries a set caption:

> ranked by savings ceiling, not application order.

The sequence lives in a different part of the report, "Proposed changes", where diffs are numbered with free wins first, effort and budgets next, and model changes last. The team's tickets should follow those numbers, which puts quality-neutral levers like prompt caching ahead of a model swap.